A nonprofit's donation platform is maintained by two volunteers and a coding agent. One volunteer is writing the ticket for a change that lets Claude Fable 5.1, the lead agent, carry on while its subagents (the helpers it delegates to) are busy, and she wants the ticket to list every required piece.

There are three:

1. The tool that starts a subagent returns immediately.
2. When a subagent's result is ready, the harness that runs the agent passes it to the lead in a later `user` message.
3. The lead has a separate tool it can call to wait for a result.

On coding tasks, this arrangement lowers average time to completion at similar quality, token usage, and cost. The ticket should also set expectations: Claude Fable 5.1 still often waits, and the time is saved in the runs where it continues with other work.